A ski resort's staffing planner makes two kinds of repeat calls to Claude: a manager's follow-up question, and a resumed call when a long job is paused. The developer wrote separate session-tracking code for each.

One value covers both cases when the requests use Agent Skills (folders of instructions, scripts and resources that run through the code execution tool) in the Claude Messages API. That value is the container ID, read from `response.container.id`. It goes in the `id` field of the next request's `container` object, beside `skills`. In the Python SDK, this value is passed as `container=`:

```python
container = {
    "id": response.container.id,
    "skills": [{"type": "anthropic", "skill_id": "xlsx", "version": "latest"}],
}
```

The same object serves an ordinary follow-up message and a continuation after the `pause_turn` stop reason. If a `pause_turn` continuation leaves the ID out, it runs in a new container, and files from earlier in the turn are lost.